**Why the TypeScript MCP client does not store an empty Claude reply**

An assistant message with no content is rejected by the Anthropic Messages API, and the stored history is sent again with later requests. The Model Context Protocol's TypeScript tutorial client (SDK 2.0.0 or higher) therefore guards the step that saves Claude's final reply:

```typescript
if (response.content.length > 0) {
  this.messages.push({ role: "assistant", content: response.content });
}
```

Stored or not, the loop in `processQuery` then finishes. This path applies to responses that were neither refused nor cut off at `max_tokens` and whose `stop_reason` is something other than `"tool_use"`.